Searching an old repository for a wine-club newsletter generator, a maintainer finds several Claude model strings for Amazon Bedrock and wants to flag the ones on their way out.

Anthropic's `bedrock-runtime` model table marks three models as deprecated. The prefix listed with each is the routing part of its inference profile ID.

| Deprecated model | Base model ID | Prefixes |
| :-- | :-- | :-- |
| Claude Opus 4.5 | `anthropic.claude-opus-4-5-20251101-v1:0` | `global`, `us`, `eu` |
| Claude Opus 4.1 | `anthropic.claude-opus-4-1-20250805-v1:0` | `us` |
| Claude Sonnet 4.5 | `anthropic.claude-sonnet-4-5-20250929-v1:0` | `global`, `us`, `eu`, `jp`, `au` |

A dated ID is not itself the sign: Claude Haiku 4.5 (`anthropic.claude-haiku-4-5-20251001-v1:0`) isn't marked deprecated. For retirement dates, the maintainer should use Amazon Bedrock's model lifecycle page. While these models stay in use, the Anthropic SDK should be pinned, since they don't support API version `2026-10-21` on Bedrock.